**We want to switch off Claude Code's "Scheduled tasks". Will anything else be affected, and how do I confirm the state?**

Cowork is affected too. Turning off "Scheduled tasks" also turns off Cowork's scheduled tasks in the cloud. Claude Tag's scheduled tasks can still run, so the setting does not end every kind of scheduled work.

To confirm the state, read the boolean `claude_code_routines_enabled` from the Compliance API's effective organization settings endpoint, GET `/v1/compliance/organizations/{organization_id}/settings`. The identifier says "routines" while the admin label says "Scheduled tasks". It reports whether members can create tasks that run Claude Code in the cloud, either on a schedule or when triggered by a webhook.